Before sketching the architecture for a museum audio-guide app, Aiko lists the pieces that she assumes she must build herself around Claude. A colleague asks whether the platform already offers some of them, and she realizes she has never seen a list of what exists.

The Claude Platform Features Overview is that list. It names the platform's features, says what each one is for, and shows where each is available:

```
https://platform.claude.com/docs/en/build-with-claude/overview.md
```

Aiko can hold her build list against the page, match each need to a feature by its stated purpose, and then confirm that the feature is available where she plans to run the app. Her coding agent can retrieve the page with a web fetch tool or `curl` if the recommended Claude Platform docs MCP server's tools are unavailable, and the `.md` URL returns Markdown.